**Q: Am I right that Anthropic's sample CLAUDE.md includes practical setup details like the runtime version and install command, not just coding rules?**

That's right. In the sample project-level CLAUDE.md from Anthropic's guide "Scaling agentic coding across your organization", the first heading is Development Environment, and it records three things for the sample project:

```markdown
## Development Environment
- Use Node.js 18+ with nvm for version management
- Run `npm run setup` for initial environment configuration
- All database changes require migration files in `/migrations`
```

The first bullet names the runtime version and the version manager. The second gives the command for initial environment setup. The third is a rule that every database change needs a migration file in a designated directory. Node.js, nvm and `/migrations` are the choices of the sample project, a cloud task scheduler called Project Feline.